**Q: I'm new to all this. What should be on my laptop before I try the Anthropic managed Claude service on Google Cloud?**

Everyone setting up Claude Models on Google Cloud (Anthropic managed) needs two things: a Google Cloud project and the gcloud CLI, Google Cloud's command-line tool, installed.

The rest depends on how you plan to use Claude. Calling it from Python takes Python 3.10 or later. Using Claude Code takes Claude Code version 2.1.307 or later. The first command below shows your Claude Code version, and the second updates it:

```bash
claude --version
claude update
```

If the gcloud CLI is freshly installed, also sign it in with `gcloud auth login` or `gcloud init`.